**Where dynamic server management fits best**

Dynamic server management, the Model Context Protocol (MCP) host pattern of connecting to a server only when the model needs its capabilities, works especially well for general-purpose agents. With such an agent, the user's intent isn't known upfront. The agent therefore starts with a minimal set of always-on servers and connects other servers as they become needed.